A freelance developer maintains a music-lesson app for iPad and is quoting a client for swapping in a newer video library. She wonders whether replacing the files is the whole job or whether her estimate needs time for checks.

The iOS versioning reference in the video-sdk skill of the Zoom plugin for Claude advises two checks for the Zoom Video SDK on iOS, each with its own trigger.

On upgrade, it says to recheck the Swift/ObjC bridge, which lets Swift and Objective-C code work together, and the framework embedding settings, which govern how the SDK framework is included in the app.

When moving between minor or major versions, it says to audit deprecated APIs, those marked for retirement, from the iOS reference. If her client's app is moving from 2.5.0 to a different minor or major version, both checks apply and both belong in the estimate.